**`path_prefixes` on a Claude Tag credential**

The `path_prefixes` field limits a credential in a Claude Tag bundle to some paths on its `allowed_hosts`. A credential is a secret that Agent Proxy adds to Claude's requests. The field is optional and is sent in the body of `POST /v1/organizations/claude_tag/bundles/$BUNDLE_ID/credentials` in the Claude Tag API (beta, Claude Enterprise plan). Its value is a list:

```json
"path_prefixes": ["/v1/invoices/"]
```